Claude Models on Google Cloud (Google managed) places rate limits, data handling, and billing with Google Cloud. Google Cloud manages rate limits and quotas, and its "Quotas for Anthropic Claude models" page explains how to request a quota increase. It also governs how data is handled, and it issues the invoice. Prices appear on Google Cloud's Generative AI pricing page and vary with the endpoint type, which is global, multi-region, or regional.